A bug is hiding somewhere in Ingrid's inventory project, which combines a Python MCP server with a larger application. With everything running at once, she can't tell which part is at fault, and each attempt at a fix means setting up the whole stack again.

The MCP Inspector, the browser-based tool in the Python MCP SDK, gives her a tighter loop. She changes the server code, tests the individual tool through the inspector, verifies the result without a full application setup and debugs the issue in isolation. To begin, she activates her Python environment and runs:

```bash
mcp dev mcp_server.py
```

This now opens version 2 of the inspector, which needs Node.js 22.19 or later. There she turns on the switch on the server's card and runs the suspect tool with "Execute Tool".